What does this Skill do, and when should it be used? Both answers belong in the metadata of an Agent Skill, which is pre-loaded at startup, while Claude reads the full `SKILL.md` only after the Skill becomes relevant. The answers should be written in specific language that includes the key terms of the task. The place for them is the `description` field of the `SKILL.md` YAML frontmatter.